Some systems have to provision their Claude Managed Agents resources programmatically, and syncing version-controlled files with `ant apply`, the recommended approach, does not cover their case. Go code can then create the agent and the environment itself. Placement matters in production: creation is a setup step, never part of handling a request, and sessions later reuse the stored agent ID. The Anthropic Go SDK methods for this are `client.Beta.Environments.New` for environments and `client.Beta.Agents.New` for agents.